During online trivia nights, the quizmaster wants to post announcements to the whole room and also send a hint to a single player. The volunteer who built the game on the Zoom Video SDK for Web turns to in-session chat. As the video-sdk/web skill of the partner-built Zoom plugin in Anthropic's knowledge-work-plugins repository shows, the chat client comes from `client.getChatClient()`. Its `send` method reaches everyone, while `sendToUser` takes a user ID and delivers a private message.

```javascript
const chatClient = client.getChatClient();

await chatClient.send('Hello, everyone!');
await chatClient.sendToUser(userId, 'Private message');

client.on('chat-on-message', (payload) => {
  console.log(`${payload.sender.name}: ${payload.message}`);
});
```

Incoming messages arrive through the `chat-on-message` event on `client`. The payload carries the author in `sender.name` and the text in `message`, which is what the volunteer needs to print each line in the game's message panel.